**I just agreed to facilitate an MCP Interest Group. What am I on the hook for around meetings?**

SEP-2149, the Model Context Protocol's group governance and charter template (a Final process proposal created 2025-01-15), sets three meeting duties for every Lead. They apply equally to Working Group Leads and to Interest Group Facilitators, which is the name for an Interest Group's Leads. You schedule and facilitate regular meetings. You set each agenda in collaboration with participants and publish it in advance. After the meeting, you ensure that the notes are published within 48 hours. An individual group charter cannot override these duties.